An error result is a `user.custom_tool_result` event with `is_error` set to `True`. Claude Managed Agents (beta) keeps a custom tool call open until it has a result, so a failing tool still owes the session one. This Python function catches the exception from `run_deploy`, the client's own deployment code, and sends a result either way:

```python
def deploy(call_id: str, tool_input: dict[str, object]) -> None:
    try:
        text, is_error = run_deploy(tool_input), False
    except Exception as error:
        text, is_error = f"Deploy failed: {error}", True
    client.beta.sessions.events.send(
        session_id,
        events=[
            {
                "type": "user.custom_tool_result",
                "custom_tool_use_id": call_id,
                "content": [{"type": "text", "text": text}],
                "is_error": is_error,
            },
        ],
    )
```